A Java service at a car rental firm pulls Claude usage per project and has never sent an end date. When the developer asks for day-by-day buckets so that he can draw a trend line, the call starts failing.

The missing piece is the end of the range. In the Usage and Cost Analytics API, a request that groups by project or project tag requires `ending_at` in two cases: when it sets `time_bucket_width`, or when it groups by another dimension such as `model`. Another dimension means anything except `claude_project_id`, project tags, `cost_type`, and `token_type`.

His Java code now sets `timeBucketWidth` to `1d`, so it must also set `endingAt`, and the range can be at most 31 days. PHP uses `endingAt` too, while C# and Go use `EndingAt`. Grouping by project or project tag is in beta under the header `analytics-usage-cost-2026-08-24`.